**Am I right that Anthropic's sample REST API prompt expects Docker files and a Postman collection from Claude Code, and not only the app code?**

Yes, both are on the list. The sample prompt in the guide "Scaling agentic coding across your organization" names eight expected deliverables:

1. A complete Express.js application with all endpoints implemented
2. A PostgreSQL database schema with setup scripts
3. A comprehensive test suite with high coverage
4. API documentation (Swagger/OpenAPI spec)
5. A README with setup instructions and API usage examples
6. Docker configuration for easy deployment
7. Example environment configuration files
8. A Postman collection for API testing